# How to set up Sign in with Claude, from the Console to review

Sign in with Claude, currently in beta, lets people use their Claude account to sign up for and sign in to your app. Setup starts in the Claude Console.

**Before you begin.** You must hold the Admin role in a Claude Console organization. If that organization is managed through a cloud provider, it can't create an app.

**Steps**

1. In the Claude Console, create an OAuth app.
2. Find What the app can do and select "Sign in with Claude for individuals."
3. When the prompt for the terms appears, accept them.
4. Enter your redirect URIs, then set up client authentication.
5. Put a sign-in button on your app's login page.
6. Try the sign-in with test users. You can have up to 10.
7. Verify the domain of your app.
8. Publish the app so that it goes to review.

**After you publish.** Your app isn't open to everyone until Anthropic has reviewed it. Anthropic has no set review time, so avoid committing to a launch date that depends on a particular turnaround.

**When steps 7 and 8 can be skipped.** Domain verification and review are both optional in two cases: your organization has invoiced billing, or the app is limited to your own organization. Meeting either condition is enough.